**We need IAM-controlled access and charges on our AWS bill, but we also can't lose any Claude API features. Which AWS route fits?**

Choose Claude Platform on AWS. It exists for that combination: AWS-native IAM access control and AWS billing, together with full parity with Anthropic's API. Anthropic operates it, so the API surface matches the first-party Claude API the same day, apart from some per-feature exceptions that you should check for the features you depend on.

The other route, Amazon Bedrock, is the right pick when what you want is Bedrock's own ecosystem. AWS runs that service, its release schedules vary, and it carries a subset of features. The two offerings coexist, so the choice depends on which of those needs describes your project.